Cached server-managed settings apply immediately when Claude Code starts on later launches, and a fresh fetch from Anthropic runs in the background. Some parts wait until the server confirms the payload: cached `modelPricing` and `managedMcpServers` values, the environment variables Claude Code withholds, and any removal, repositioning or disabling of the built-in guard by a cached plugin list. Where an endpoint-managed source (MDM or a device file) lists or enables plugins of its own, the organization standing of a plugin enabled only by a cached list also waits. Values withheld at startup remain withheld until a fetch succeeds.